Having just been handed a compliance key, a security engineer named Lachlan wants to try one request from a terminal before writing any integration code. His goal is to see his company's Claude projects come back as JSON.

The Compliance API's List projects endpoint serves as that test. With the key stored in the `ANTHROPIC_COMPLIANCE_API_KEY` environment variable, the call is:

```bash
curl https://api.anthropic.com/v1/compliance/apps/projects \
    -H 'anthropic-version: 2026-10-21' \
    -H "Authorization: Bearer $ANTHROPIC_COMPLIANCE_API_KEY"
```

This sends a `GET` to `/v1/compliance/apps/projects`, passes the key as a bearer token in the `Authorization` header, and sets `anthropic-version` to `2026-10-21`. The endpoint lists two headers: `anthropic-version`, a string, and `x-api-key`, an optional string that this call leaves out. A 200 response contains `data`, `has_more` and `next_page`.